**Handing agents documents to read**

An agent told to read pricing rules from `/mnt/user-data/pricing_rules.md` needs that file placed at the path when its session is created. Claude Managed Agents (beta) does this in two steps with the Python SDK. First, the text is encoded to bytes and uploaded with `client.beta.files.upload`. Second, the uploaded file's ID is paired with a `mount_path` in a dictionary, and the collected dictionaries are handed to session creation as the `resources` argument.

```python
f = client.beta.files.upload(
    file=("pricing_rules.md", PRICING.encode(), "text/plain")
)
session = client.beta.sessions.create(
    agent={"type": "agent", "id": coordinator.id, "version": coordinator.version},
    environment_id=env.id,
    resources=[{
        "type": "file",
        "file_id": f.id,
        "mount_path": "/mnt/user-data/pricing_rules.md",
    }],
    title="Proposal: Meridian Health",
    betas=["managed-agents-2026-04-01"],
)
```